Fatima, a QA engineer, has just started an analysis of `NVDA` and wants proof of what is happening behind the progress card. She is working through Act 3 of the research-desk workshop in Anthropic's cwc-workshops repository, which runs on Claude Managed Agents.

After she types the ticker on the Scorecards tab and clicks **Analyze**, the progress card offers a session link. Opening it in the Claude Console shows three things:

1. The specialist agents appear as threads.
2. The outcome kickoff is there, along with the grader's `span.outcome_evaluation_*` events. An outcome is a description of done plus a rubric that the platform grades.
3. The agent writes `scorecard.json` and a memory note.

When the run finishes, the validated scorecard appears in the table, and the Memory tab shows the note under `/companies/NVDA/`.